A maintainer in the Model Context Protocol (MCP) project notices that a certificate on a project site is close to expiring. While looking into it, she finds an old storage resource that nobody seems to use. She wonders which group deals with such things.

Both findings fit the scope of the MCP Infrastructure Working Group. Its hosting and publishing area covers websites, documentation hosting, CI/CD, deployment, package publishing access, domains, DNS and certificates. Its supporting resources area covers compute, storage, credentials and other infrastructure MCP needs now or adopts later. Its maintenance area covers monitoring, upgrades, recovery, ownership changes and removal of unused resources. The certificate is a hosting matter, and the idle storage is a maintenance matter. If either belongs to another team, a change needs agreement with the responsible owners.